**`-p` and `--print` in Claude Code**

The `-p` flag, whose long form is `--print`, makes a `claude` command run non-interactively. You supply the prompt on the command line along with any CLI options that the run needs. The first command below asks about a codebase and prints Claude's response. The second hands Claude Code a bug-fixing task and uses `--allowedTools` to auto-approve the Read, Edit, and Bash tools. Some CLI options, such as `--bg`, cannot be combined with `-p`.

```bash
claude -p "What does the auth module do?"
claude -p "Find and fix the bug in auth.py" --allowedTools "Read,Edit,Bash"
```